**Proposal: one Claude API authentication method for a mixed AWS fleet**

**Context.** The platform group runs a chat backend on EKS, batch workers on ECS, scheduled Lambda functions, and two EC2 instances. All of them call the Claude API. Workload Identity Federation authenticates such workloads by exchanging an OIDC identity token that AWS signs.

**Options.** AWS workloads have two paths. One obtains the token from the AWS STS `GetWebIdentityToken` API and is the recommended route. The other uses Kubernetes projected tokens and is open to EKS alone.

**Recommendation.** Adopt the STS path everywhere. The call draws on the ambient AWS credentials of whatever workload makes it, so the same integration spans all four services. Its AWS-signed token asserts the IAM identity of the caller.

**Alternative considered.** The projected-token path would save configuration steps for the chat backend. It operates only inside a pod, however, which leaves the ECS, Lambda, and EC2 workloads uncovered.

**What each workload must have.** Every pod, task, function, and instance needs an attached IAM role, plus the `aws` CLI or an AWS SDK.

**Permission to add.** The IAM role that a Lambda function, EC2 instance, or ECS task runs as receives the following policy. It allows just `sts:GetWebIdentityToken`, with `*` as the resource.

```json
{
  "Version": "2012-10-17",
  "Statement": [
    {
      "Effect": "Allow",
      "Action": ["sts:GetWebIdentityToken"],
      "Resource": "*"
    }
  ]
}
```

**Follow-up.** Service owners should list each role's ARN so that federation rules, which map tokens to Anthropic service accounts, can be written against them.